**A test laptop that never leaves standard mode**

Before a rollout at a regional hospital supplier, Grace prepares a pilot laptop. She adds a few managed settings to Claude Desktop, launches it, and sees the ordinary standard mode rather than the company deployment she expected. A colleague's machine, which also names no backend, opens differently.

The key to check is `inferenceProvider`, the managed-configuration key that selects the inference backend for Claude Desktop on 3P (third-party mode). When it is unset, Claude Desktop opens in standard mode. The exception is when another key asks for third-party mode, and `bootstrapUrl` ("Bootstrap config URL") is one such key, so it is worth looking for on the colleague's machine.

To activate third-party mode on her own laptop, Grace sets `inferenceProvider` to a supported value such as `vertex`.